**`review_and_cleanup_skills` and its `dry_run` parameter**

`review_and_cleanup_skills(client, dry_run=True)` is a Python helper defined in the Claude Cookbook notebook on custom skills for Claude. It reviews the custom skills in a workspace and can selectively remove the ones the notebook created once testing is finished. The default is a dry run, which only shows what would be deleted. Passing `dry_run=False` permanently deletes the skills created in the notebook.

```python
review_and_cleanup_skills(client)                 # dry run, nothing is deleted
review_and_cleanup_skills(client, dry_run=False)  # permanent deletion
```